**Self-check quiz: subscriptions and the Claude Code Analytics API**

The Claude Code Analytics API is an Admin API endpoint that reports daily Claude Code metrics. These four questions test what it covers when Claude subscription plans are involved.

**1. Lena signs in to Claude Code with her Pro subscription. Will her sessions appear in the results?**
No. Signing in with a subscription plan such as Pro, Max, Team or Enterprise attributes the usage to the person's claude.ai organization, and this API does not return it. It tracks only Claude Code usage on the Claude API.

**2. A record contains `"customer_type": "subscription"`. Does that contradict the first answer?**
It does not. The `customer_type` field holds either `api` or `subscription`, and a record with either value describes usage authenticated against your Claude Console organization. The value is not evidence that claude.ai plan usage is being reported.

**3. Which method can capture subscription usage whatever the plan?**
OpenTelemetry export, and only that one. The other two methods have plan requirements: the Analytics dashboard in claude.ai is offered on Team and Enterprise plans, and the Claude Enterprise Analytics API serves Claude Enterprise organizations alone.

**4. A company on the claude.ai Team plan wants to follow its developers' subscription usage of Claude Code. What can it use?**
It has two choices: the Analytics dashboard in claude.ai or OpenTelemetry export. The Claude Enterprise Analytics API is closed to it, since that API isn't available outside Claude Enterprise. The Admin API is also unavailable to organizations on the claude.ai Team plan, although a company that has a Claude Console organization can use the Admin API with that organization.